Dana maintains a small web shop's codebase and keeps typing the same reminder into Claude Code: "run the linter after you change that file." She wants the check to run every time a file changes, and to stay quiet when Claude only reads or searches.

Claude Code hooks cover this. A hook is a handler that runs automatically at a set point in a session. She picks the `PostToolUse` event and gives it the matcher `Edit|Write`, a list of two exact tool names, so the hook fires only when Claude writes or edits a file. The handler is a shell command that points to her script:

```json
{
  "hooks": {
    "PostToolUse": [
      {
        "matcher": "Edit|Write",
        "hooks": [
          {
            "type": "command",
            "command": "/path/to/lint-check.sh"
          }
        ]
      }
    ]
  }
}
```

This goes in a JSON settings file. In `.claude/settings.json` it covers the single project and can be committed to the repo for her teammates.